**`claude_code_security_scan_created` (Compliance API activity)**

`claude_code_security_scan_created` marks the start of a Claude Code Security scan in the Compliance API activity feed, which is read with `GET /v1/compliance/activities`. Two string fields describe the scan. The `scan_id` field is the tagged ID of the scan that was created, and `scan_project_id` is the tagged ID of the scan project that the scan belongs to. Neither field is marked optional.